For reviewing production sessions, an agent has six tools whose names start with `review-`: `review-close`, `review-snapshot`, `review-list-sessions`, `review-open`, `review-summary` and `review-zoom`. All six appear in the tool list of the Subtext connector, the Claude marketplace entry for a session replay product that is built for agents instead of humans.